Red Team Access is the tier of Anthropic's Cyber Verification Program (CVP) built for penetration testing firms and for in-house red teams whose core work is offensive. It covers authorized penetration testing, red teaming, adversary emulation, offensive tool development, and exploit development with Claude. Only organizations can apply, the eligible plans are Enterprise and API, and the tier allows up to 75 approved users.